Splitting coding tasks between `low` and `medium` effort on Claude Opus 5.5 alone gives a calculated straight line of cost against pass rate. Anthropic used that line to ask whether a second model does better at the same spend on its internal coding benchmark, run on Claude Managed Agents. The gaps were 1.1 points above the line with no added prompt and 0.5 above with a delegation prompt, and both intervals span zero. So no advantage or disadvantage was shown for Claude Haiku 5.5 subagents under Claude Opus 5.5.